**Five misconceptions about running Claude through a Google Cloud project**

Each claim below concerns Claude Models on Google Cloud (Anthropic managed), where Anthropic runs the Claude API and Google Cloud handles access and billing.

**"Google is the data processor."** That role belongs to Anthropic, and retention follows the Claude API's data retention policy, model-specific requirements included.

**"All processing happens inside Google Cloud."** Some supporting services process data elsewhere. Anthropic's trust and safety systems are one example.

**"Zero data retention (ZDR) automatically includes Claude Opus 5.6."** Claude Opus 5.6 is a Covered Model, meaning it requires 30-day data retention unless the organization qualifies to use it under ZDR. The Anthropic account representative can say whether an organization qualifies. One that doesn't should keep ZDR-dependent workloads on a model without that requirement, or consider the other ways to use a Covered Model.

**"Cloud Audit Logs capture every API call from the start."** Only Admin Activity logs are always on, and they cover the encryption key routes plus some other organization-level routes that the IAM permissions page doesn't list. Most routes belong to Data Access logs, which are off by default. That group includes messages, batches, files, skills, models, and Claude Managed Agents resources such as credential vaults.

**"Cloud Audit Logs show what people change in the Claude Console."** The entries, found under `claude.googleapis.com`, cover only requests passing through that service. Opening the Claude Console appears in the Admin Activity logs, yet what follows can go unrecorded. The way to record Console changes is to turn on the Compliance API and read its Activity Feed.